Adobe Experience Manager, often shortened to AEM, has a plugin listed in the Claude marketplace. The listing carries the tagline "Manage your Adobe Experience Manager content" and an "Add to Claude" button. Once the plugin is added, Claude can be used to manage content held in AEM, which the listing describes in terms of pages, content fragments and assets.